A student has her portfolio app halfway working. Claude asked for a price lookup, her code ran it and got "259.75 USD", and now she is unsure how to hand that answer back.

In the Claude API, the output of a client tool (a tool that the developer's code runs) goes back to the model as a `tool_result` content block, placed in a subsequent `user` message. Its `tool_use_id` is the `id` of the `tool_use` block in which Claude requested the call. Her request came with the `id` `toolu_01D7FLrfh4GYq7yT1ULFeyMV`, so the block she sends is:

```json
{
  "type": "tool_result",
  "tool_use_id": "toolu_01D7FLrfh4GYq7yT1ULFeyMV",
  "content": "259.75 USD"
}
```

The `content` field carries what her function returned. Returning results is optional. These steps cover client tools, since each server tool has its own behavior.